Learners following the "Claude with Amazon Bedrock" course on Claude Academy read about three model families, Opus, Sonnet and Haiku, and how each balances intelligence, speed and cost. For its examples, the course relies on one specific model from the fastest of those families. The model that those examples use is Claude Haiku 4.5.